From a mobile or web chat, Claude can't take control of a member's computer when the Claude Enterprise organization has customer-managed encryption keys (CMEK). The Computer access setting that would permit it is locked off, though chats in Claude Desktop on that machine fall outside what the setting governs. For tasks in the member's browser, the relevant feature is Claude in Chrome. The organization's key encrypts it, and admins reach its setting through **Organization settings** in claude.ai (claude.ai/admin-settings/browser-extension).